**Does the integration-management report remind you before the reps expire?**

Yes. The status report from the integration-management skill, which belongs to the corporate-legal plugin in Anthropic's claude-for-legal repository and runs with `--report`, ends with a block headed "KEY DATES COMING UP." Alongside other milestones and deadlines, it lists the date on which rep survival expires, meaning the end of the survival period for the purchase agreement's representations and warranties. The line carries a prompt for the attorney:

```
[date] — Rep survival expires — confirm no pending indemnification claims
```

The reader is therefore asked to verify that no indemnification claims are pending as that expiry date approaches.